A site reliability engineer is asked to list every service that a colleague's fork of an autonomous coding demo touches, so that the team knows where logs, secrets and images live.

The fork comes from anthropics/riv2025-long-horizon-coding-agent-demo, archived after AWS re:Invent 2025, and its harness (the system that runs the agent) spreads these jobs across specific services. Observability comes from AWS Distro for OpenTelemetry (ADOT) and CloudWatch Logs. Infrastructure is defined with AWS CDK in TypeScript and CloudFormation. Container images sit in Amazon ECR, secrets in AWS Secrets Manager, and state coordination goes through AWS SSM Parameter Store. The frontend is hosted on S3 + CloudFront. Continuous integration and delivery run as five GitHub Actions workflows, and Playwright handles the harness's end-to-end tests.